Once the Claude Messages API has summarized a long chat through threshold compaction, a beta enabled with `compact-2026-01-12`, your application must pass the summary back on later requests. Caching that text takes one extra field, because compaction and prompt caching work well together. The summary travels as a `compaction` block in an assistant message, and a `cache_control` breakpoint goes directly on it:

```json
{
  "type": "compaction",
  "content": "[summary text]",
  "cache_control": { "type": "ephemeral" }
}
```